`CHAIN-BREAK` is how `prefix_diff.py` prints its `!` chain line when diffing consecutive captured Claude API requests. It marks a real break, not a warning, and it counts toward the script's exit status. The line fires when turns that were already sent return with their thinking blocks altered in a way the API rejects on models with preserved thinking, such as Claude Fable 5.2 or Sonnet 5.5+. Removing a block from the middle of the sequence and reordering blocks are examples. Summarized messages that were left unremoved trigger it as well.